Scores taken before a grader change cannot be compared with scores taken after it. An eval that shows trends over time should therefore note, for each data point, which version of the grader generated it. The grader's prompt, its rubric and any code that normalises answers should likewise be kept under versioning together with the tasks. This guidance is the "Grader is versioned with the tasks" check in `audit.md`, the eval health checklist of the eval-audit-and-sweep skill from Anthropic's "Picking the Right Model" workshop.